A junior analyst at a brokerage has a list of thirty things that could go wrong for a company her team is about to start covering. She wants to know how many belong in the final report and how much to say about each.

The initiating-coverage skill, part of the equity-research plugin in Anthropic's financial-services repository, sets a fixed shape for this. In Task 5, the step that assembles the final Word report, the Risk Assessment runs 600-900 words. It holds 8-12 risks in total, organized into 4 categories, and each risk gets 50-100 words.

The material is pulled from the Task 1 research document, the 6-8K-word company write-up that the skill produces first and that Task 5 requires before it starts. Measured against that format, her list of thirty is far too long.